`status.type` and `status.paused_reason` describe a pause on a self-hosted Claude Managed Agents server. The response to the pause request has the type `pausing`, and the agent usually gets to `paused` within 30 seconds. Inside `paused_reason`, `type` is `manual`, `paused_by` identifies who paused the agent, and `paused_at` gives the time. A shortened response looks like this:

```json
{
  "id": "agent_local_011CYm1BLqPXpQRk5khsSXrs",
  "type": "agent",
  "status": {
    "type": "pausing",
    "paused_reason": {
      "type": "manual",
      "paused_by": { "type": "api_actor", "api_key_id": "server" },
      "paused_at": "2026-11-30T19:47:31.371070Z"
    }
  }
}
```